The label `stored_at` in Anthropic's sample Security posture detection rules stands for the time when you stored an activity. It is not a field name of the Compliance API Activity Feed. The sample queries follow no particular query language, and their names fall into three groups: Activity Feed fields such as `actor.type`, the label `stored_at`, and anything else, which is your own list or alias. An example of the last group is `allowed_user_ids`, a list of people who manage attestations.